A head of product at a subscription software company keeps hearing that a new feature confuses people, and she wants a vendor whose tool can spot the confusing parts and help repair them. One option is Novus, made by Pendo. Pendo is a medium-sized software company in North America. It provides product analytics and AI tools that help companies understand user behavior and act on it to drive product adoption. Novus is Pendo's product for detecting and fixing usability issues in customer applications. It runs on Claude Managed Agents, Anthropic's suite of composable APIs for building and deploying cloud-hosted agents at scale. Anthropic published a customer Q&A with Pendo's Chief AI Officer, Zain Lakhani, about how Managed Agents powers the product.